**Habits from ordinary Node code compared with anthropic-sdk-typescript practice**

The CLAUDE.md guide in the anthropic-sdk-typescript repository rules out several common habits and names what to do in their place.

| Avoid | Do this |
|---|---|
| `process.env` | Read environment variables with `readEnv` |
| `Buffer` or `require` outside Node-only modules | Use `src/internal/utils/base64.ts` and `uuid4()` |
| `process` at module scope with no guard | Cover it with a `typeof process` (or `globalThis.process?.`) guard |
| `fs` | Go through `src/internal/secure-fs/node.ts` |
| `child_process` or `process.kill` | Go through `src/internal/secure-process/node.ts` |
| A new runtime dependency | Use a platform API |
| Matching an error's text | Match on the failure's type or value |

The `fs` row is enforced by eslint. Its rule in `eslint.config.mjs` lists the files that still use `fs`, and a file comes off the list when it moves over. The process rule has a list of its own.

The dependency row has one allowance: a package the SDK imports only for types can be a normal dependency. Security floors are set under `pnpm.overrides`, each scoped to a major version in this form:

```
"pkg@N": "^N.x.y"
```

Error text is off limits for matching because it changes without notice.

Some rules are plain prohibitions. Imports are not hidden from bundlers with `webpackIgnore` comments, variable specifiers, or `eval`. Secrets are kept out of errors, logs, and debug output. Library code never prints to stdout. The guide also warns that a `*Sync` call blocks the caller's event loop.